**The trace-format spot-check**

The trace-format spot-check confirms that recorded conversations are stored correctly in a report from the claude-api skill's `/claude-api hillclimb` workflow. How it is done depends on the builder. With the full viewer, `build-report.mjs`, open one transcript and confirm that it renders as distinct turn cards and not as a single text blob. With the lite report from `build-report-lite.mjs`, open a linked trace file and confirm that it is a JSON list of `{role, content}` turns.